An organization whose information is spread across Slack, Google Workspace, and Microsoft 365 can search those connected services, and others, together from Claude. Claude's Microsoft 365 connector takes part in this unified search, with Microsoft 365 queried next to the other connected services. The feature that does this is enterprise search, and it has to be enabled for the combined querying to happen.